**Q: I ran a few model comparisons on our existing Claude prompt already. Can those numbers go in the final report?**

Only if the prompt and request config were audited first. In a Claude cost-reduction search, two checks come before any measurement you intend to keep: run the `prompt-audit` procedure on the existing prompt, and compare your request parameters with the current API surface. Dated prompt content and legacy parameters corrupt every later comparison, so unaudited numbers may reflect old wording or old settings more than the models themselves. The fix is cheap and happens once. Do the audit, then rerun the comparisons, and everything downstream, including the search over model tiers and effort levels, carries less noise.